# Where signing in with Claude stands: status, shared rules, and organizations

Three background points shape any plan to adopt signing in with Claude, the Claude Platform feature that lets an app identify a person through an ID token.

## Its status

Anthropic offers the feature as a Beta Service, which is prerelease software. Two sets of terms apply: the agreement you hold with Anthropic, for instance the Commercial Terms of Service, and the Service Specific Terms. During the beta, nothing guarantees that endpoints, parameters, or behavior will stay as they are, and production use might not be appropriate.

## Its relation to Linked billing

Sign-in and Linked billing rest on common ground. Endpoints, client authentication, token requests, lifetimes, and redirect URI rules are described once, as general OAuth endpoints and parameters, for both. Sign-in adds its own values and rules, and those take precedence for sign-in requests wherever the two sets differ. The authorization request shows this: `connection_type`, `connection_auth_target`, and `user_profile_id` are left out when the purpose is sign-in.

## Its treatment of organizations

Whether the person must choose an organization depends on what the request contains. Two conditions together remove the need: every scope is a sign-in scope (`openid`, `email`, `profile`, or `offline_access`), and `connection_type` is absent. The approval page then shows no organization selection. Any request outside those conditions, such as one for Linked billing, needs one of the person's Claude organizations.

The missing selection step doesn't mean that everyone can sign in. The **Who can link** setting on the app is able to limit sign-in to members of your organization, even for a request that asks for sign-in scopes alone.